**Context and specificity in Claude Cowork prompts**

Anthropic's Claude Cowork Product Guide attributes good results with Claude Cowork to habits and not to any secret feature. The people who get the most out of it, the guide says, front-load context, are specific about what they want, and know when to stop and hand off.

Front-loading means giving Claude Cowork the context it needs at the start. The guide puts the contrast this way: a good prompt front-loads context, and a bad one makes Claude Cowork guess.

One of the guide's illustrative examples concerns research and synthesis. "Summarize what's happening with the pricing project" is the less effective request. The effective version reads: "Read the docs in my Drive folder 'Pricing 2026' and the last two weeks of #pricing-wg in Slack. Summarize where we've landed on the enterprise tier debate and what's still open. Skip anything older than April 1." That prompt names a folder and a channel, sets a time window, states what to surface, and states what to skip.

The inbox and messaging example follows the same pattern. In place of "Find anything important in Slack," the stronger prompt lists the channels and senders to check over the last 72 hours, asks for @-mentions, urgent items and pending decisions, and excludes standups and bot posts.

Specificity also applies to the thing being produced. By the guide's estimate, "Write a summary" is ten times weaker than "Write a one-page summary for our VP of Product that leads with the recommendation and keeps the background to a single paragraph."